`org_api_key_limit_exceeded` and `workspace_api_key_limit_exceeded` are two error codes of the Claude API's beta Update API Key endpoint, `POST /v1/organizations/api_keys/{api_key_id}`. Both are returned with HTTP status 400. Each one appears in the response body as the value of `error.details.error_code`, so that field is what separates one from the other when the status is the same.